A backend developer at a travel site notices that customers who open the chat from the help page nearly always need support procedures. The assistant still spends its first step fetching those instructions, and customers wait.

Anthropic's September 2, 2026 guide to commerce agents explains the delay: loading a skill, a set of instructions that the agent loads when it needs them, costs a model turn. The guide also recommends a fix. When a skill is predictable from a signal the team already has, such as the page the user arrived from, the harness should inject it before the first model call.

In his case the arrival page is that signal. The harness adds the support skill up front, and the agent skips the extra turn it would have used to load it.